To discourage sloppy edits, the developer of a spreadsheet-formula repair bot on the Claude API scored each case like this: +1 for a fixed formula, −2 for every failed attempt along the way, and 0 for leaving the sheet alone. After some tuning, the best-scoring prompt is the one that rarely touches anything.

The arithmetic explains it. A run that stumbles once and then succeeds totals −1, which is below the 0 earned by not trying. When penalties for attempting and stumbling outweigh the reward for succeeding, "do nothing" wins.

Doing nothing is a degenerate policy: it optimises the metric without solving the task. Partial credit and penalties in an eval must be balanced so that no such policy is optimal. The developer should rebalance the points until an eventual fix outscores inaction, then compare prompts again.